**Delete Bundle Domain (Claude Tag, beta Organization API)**

Delete Bundle Domain removes one Bundle Domain from a Claude Tag Bundle. A Bundle Domain is the entry that allows or blocks requests in the sessions that can use the Bundle. Once it is deleted, the requests that it allowed or blocked are decided by what else covers them. The endpoint is part of Anthropic's beta Organization API, and its path identifies the Bundle with `bundle_id` and the entry with `domain_id`.

```
DELETE /v1/organizations/claude_tag/bundles/{bundle_id}/domains/{domain_id}
```